One gap only, at Microsoft Foundry (hosted on Azure), interrupts the platform coverage of a particular Fable model for changing effort midway through a conversation. Both Amazon Bedrock offerings include it, as do Claude Platform on AWS, the Claude API, Google Cloud in both forms and Anthropic-hosted Foundry. The model is Claude Fable 5.1, and the Messages API beta is per-message effort. It is the preferred method on Claude Fable 5.1, where changing the top-level effort between requests steers the model less reliably.